An e-commerce developer uses Claude Code to write alt text for a product catalog, and his sessions accumulate hundreds of photos. On his older laptop, a session eventually reaches a point where every turn fails with `Request rejected as unprocessable by the model`. His teammate, doing similar work on a newer install, hasn't been stuck that way.

The version is the thing to compare. Claude Code v2.1.290 or later can remove older images and documents from a request that the API refused with this error and send it again. On earlier versions, a session with hundreds of images could fail with the error on every turn.

Moving to v2.1.290 or later gives him that recovery. If the message keeps appearing anyway, he presses Esc twice to step back past the turns that added the images, or runs `/clear`.